**Q: What goes into the closing task in `/math-proof:siege`?**

The Closing rule, part of the Escalation rule that begins at round ESC_ROUND, has the judge write one task file. It asks for a complete proof of exactly the missing statement, the single step the chain to the [GOAL] still lacks, or else an explicit counterexample to it. The file carries the statement verbatim as the running summary states it. Every prior result it may rest on is spliced in full, with its proof, from the answer files using `cat` or `sed`, never paraphrased. It also includes the chain's derivation of the [GOAL], so the worker sees what the statement is for and can flag a flaw, plus the judge's sketch as a suggestion the worker may discard.